Fatima owns a yoga studio and has a contract problem she wants a lawyer to look at. She is unsure what her legal plan covers, which kind of lawyer fits the issue, what papers to gather, and who is actually free to talk.

Each of those uncertainties matches a step in attorney-assist, a skill in the LegalZoom plugin for Claude that connects users to a LegalZoom attorney. The skill verifies her plan entitlements, meaning what her plan allows her to use. It matches her with the right legal specialty and compiles the relevant documentation. It also shows real-time attorney availability, with named professionals and specific time slots, so she can see who is free and when. Using attorney-assist requires a LegalZoom Business Attorney Plan.